**`Mcp-Name` encoding and validation for MCP events**

The `Mcp-Name` header, which carries the event name on Streamable HTTP requests in the MCP Events extension proposal (SEP-3415, created 2026-10-05), follows the transport's encoding and validation rules unchanged. An event name that cannot be safely represented as a plain ASCII header value MUST be sent in the transport's Base64 sentinel format. The server checks the header against the request, and if it is absent or differs from `params.name`, the request is rejected with HTTP status `400 Bad Request` and the error `HeaderMismatch` (`-32020`).